A woman who runs a commercial cleaning company wants more clients like her good ones. She is sure she knows who they are: large law offices downtown, the kind she has always hoped to serve.

The lead-finder skill in Anthropic's Small Business plugin (GitHub repository anthropics/knowledge-work-plugins) does not begin with that picture. It derives an Ideal Customer Profile, a short description of the kind of customer worth looking for, from the customers who already pay her. The skill's reference guide gives the reason: "Owners describe aspiration; the data describes reality, and the two are usually different in an important way." The starting material is therefore her customer list with revenue attached, taken from QuickBooks, HubSpot or an uploaded CSV, and the pattern comes from what those paying customers have in common.